**Q: I'm new to managing Claude Desktop. A colleague mentioned a key we can push by MDM so people only sign in to our org. What does it do, and do I lose the admin console if I use it?**

The key is `forceLoginOrgUUID`, and its value is your Claude organization's ID. Once it is deployed in a machine-level managed profile, Claude Desktop ignores any inference provider that a user sets up in the app and limits standard Claude Desktop sign-in to your organization. You keep managing settings in the Enterprise Admin Console.

Update devices first. The key requires Claude Desktop 2.37337.0 or later, because earlier versions ignore the admin console when it is set. Also note that if the profile sets only app-behavior keys, adding this key changes which settings apply.